**Web Account Manager and Windows device requirements**

Web Account Manager (WAM) is the identity broker that Claude Desktop on 3P uses for Microsoft Entra ID sign-in on Windows, and it is built into the operating system. The device must still be Entra joined, Entra hybrid joined or Entra registered, so that WAM has a work account to present. Where a Conditional Access policy requires a compliant device, the machine must also be marked compliant in Intune (or hybrid joined), as that policy requires.